**Test Plan: A Recipe Assistant's Tools on the Claude API**

*Purpose.* Effective tool use on the Claude API includes testing, which means verifying that Claude uses an application's tools correctly in various scenarios. This plan covers a recipe assistant with two user-defined tools, `search_recipes` and `convert_measurement`. Each is declared with a name, a description and an `input_schema`, the JSON Schema for its inputs.

| Scenario | Prompt or setup | Pass condition |
|---|---|---|
| Lookup | "Find a lentil soup recipe" | Claude calls `search_recipes` |
| Conversion | "How many millilitres are in two cups?" | Claude calls `convert_measurement` with the right units |
| No tool needed | "Thanks, that looks good" | No tool is called |
| Tool failure | The recipe database is switched off | The handler returns a clear error message to Claude |

*If a call is missing, unwanted or badly formed.* Reread the tool's description first. It is what Claude depends on heavily to work out when a tool applies and how to use it, so a thin description should be expanded with that detail before the scenario is run again.

*If the failure scenario produces a crash or an empty result.* Fix the handler. Errors should be handled gracefully and described informatively, for example "The recipe database is unreachable; no search was run." The message exists so that Claude can adapt to what went wrong.

*When a new tool is proposed.* Ask whether the assistant needs it. A model given too many tools can become confused, so the team limits the count and keeps the set focused on recipes. Any tool that is accepted gets its own rows in the table, and the earlier scenarios are repeated with the larger set.